**When will the next change to a Stable-classified MCP extension arrive?**

A developer who built against the published `ext-apps` or `ext-auth` specification finds its content unchanged by the move to the Stable stage. A behavior change has to wait, because the next revision of each is tied to the next core Model Context Protocol (MCP) revision. That timing has applied since the Final status of SEP-3392, the Extension Lifecycle process proposal created 2026-09-25, which put both repositories under the Stable revision rules.